**Q: In which cases does the server close open calls on a workflow run's thread?**

A workflow run's thread in Claude Managed Agents (beta, header `managed-agents-2026-04-01`) with async tools obeys the rules for a subagent's thread, and it adds two cases of its own.

First, any stop other than the session budget fails the thread. The server ends the thread's scripts and closes its open calls, including those waiting on you.

Second, success closes things too. When the server accepts the thread's result, it ends the thread's scripts and closes their calls.

Your client should tolerate late answers being rejected. If you send a result for one of these calls after the server has archived the thread, the request can return 400.